# Decision guide: placing a downtime record by its safety flag

The `daily-production-report` skill in Anthropic's Claude for Manufacturing plugin ranks downtime two ways, by total minutes and by frequency. These questions follow its rules for deciding where a downtime record belongs.

**Did the row come from the MES or historian export?** Leave it exactly as it is. Such rows are not contract records, meaning they are not governed by the contract for records from the `breakdown-diagnosis` skill. They never carry `safety_flagged`, so the field's absence on them signals nothing, and blocking them would empty the report.

**Is `source_system` equal to `breakdown_diagnosis`?** Check `safety_flagged` before the record goes anywhere.

| `safety_flagged` | Placement |
|---|---|
| True | Leads the report, after the lockout lines and above both rankings |
| False | Joins the downtime log as an ordinary row |
| Absent | Blocked; a missing flag is never read as false |

**What does blocking involve?** The record shows up in one place only, a separate list titled "Blocked — safety status unknown", placed first, above both rankings. Its entry gives the asset, the start time and the reason: *safety status missing on a diagnosis record — not ranked until confirmed.* Until the flag is known, the record is kept out of the minutes ranking, the frequency ranking and every total, and it is not priced. Tagging it "unknown" while ranking it anyway fails to block it.

**Are there no diagnosis records in the data drop at all?** That is not a clear safety status. Write this line once, after the lockout lines: "Safety status: not assessed (no breakdown diagnosis records in this drop)". The phrase "no safety issues" is never used, and an empty maintenance or quality export is never taken to mean that nothing is open.